**Limiting what each service may do, without a custom proxy**

A real-estate listings company has several backend services calling Claude Platform on AWS, the Anthropic-operated platform reached through an AWS account. A developer has begun writing a proxy to decide which service may call which endpoint.

AWS IAM already handles this. Claude Platform on AWS lets standard IAM policies grant or deny specific API actions on specific workspaces. The IAM action namespace is `aws-external-anthropic`, which is also the service name for SigV4 request signing. Actions take the form `aws-external-anthropic:<Action>`.

This statement allows real-time inference across all workspaces:

```json
{
  "Effect": "Allow",
  "Action": ["aws-external-anthropic:CreateInference"],
  "Resource": "arn:aws:aws-external-anthropic:*:*:workspace/*"
}
```

The statement is only part of a working policy. Every calling principal also needs the AWS STS actions `sts:GetWebIdentityToken` and `sts:TagGetWebIdentityToken`. With those in place, each service gets its own set of actions through its IAM policy.